Having installed the Claude desktop app from a single downloaded file, Tomás, a game developer on Debian 12, set himself a monthly reminder to fetch the file again. He assumed a hand-installed package would never get new versions.

He can delete the reminder. The Claude Desktop `.deb` for Linux (beta) does two extra things during installation. It places Anthropic's signing key at `/usr/share/keyrings/claude-desktop-archive-keyring.asc`, and it registers Anthropic's apt repository. From then on, new versions of Claude Desktop come with the system's regular package updates.

There is one exception. If repository registration was turned off with the `CLAUDE_DESKTOP_ADD_REPO` setting before installing, the package doesn't register the repository. Tomás never set it, so his ordinary system updates will carry the new versions.